Before a budget meeting, the head of a company's in-house legal department wants to know whether other legal departments are really using generative AI or whether his team would be early. His finance colleagues will ask for a number and for who produced it.

The figure comes from a 2026 FTI Consulting / Relativity General Counsel Report. It found that 87% of general counsel reported generative AI use within their teams. The share had been 44% the prior year and 20% in 2023, so reported use nearly doubled in one year. Anthropic cited these findings in its May 15, 2026 article "Deploying Claude across the legal industry." When he presents them, he should attribute the numbers to FTI Consulting and Relativity, and state that they measure what general counsel reported about their own teams.